**A Claude Code plugin component loads on Windows but not on macOS or Linux**

When a plugin's component works for Windows users and goes missing for macOS and Linux users, look at how its path is written in `plugin.json` or the marketplace entry. On those two systems Claude Code refuses a component path containing even one backslash, although the path never leaves the plugin directory. The fix is to use forward slashes as separators, as in `./commands/deploy.md`.